**Updating a Claude Managed Agents agent with the same model ID and no `effort` keeps the stored level. I assume a per-session `model` override works the same way?**

It doesn't. That preservation rule belongs to agent updates. A `model` override passed at session creation replaces the agent's `model` object in full, and the agent's own `effort` isn't carried over.

Suppose the agent is configured at `xhigh` and a session overrides `model` only to pin a geography:

```json
{"id": "claude-opus-5-6", "inference_geo": "us"}
```

That session runs at the default effort level of `claude-opus-5-6`. To hold on to the agent's level, state it in the override:

```json
{"id": "claude-opus-5-6", "inference_geo": "us", "effort": "xhigh"}
```